A log dashboard that groups Claude Messages API failures by error type will put two different problems in one bucket. Sending requests too fast and running past the usage tier's monthly spend cap each yield HTTP 429 with type `rate_limit_error`. Separating them takes one more field, nested under the error's details:

```json
"details": { "error_code": "enforced_spend_limit_reached" }
```

On the Messages API, a 429 whose `error.details.error_code` holds `enforced_spend_limit_reached` comes from the spend cap, the most the organization may spend in a calendar month.